On a low-power Linux box in a museum lobby, Dmitri shows a live Zoom feed, and he would like to cap how often the picture is redrawn so the machine doesn't draw every frame it receives.

The Zoom plugin's Linux Video SDK guide, in Anthropic's knowledge-work-plugins repository, controls frame rate with an example class, `ThrottledRenderer`. It records when the last frame was rendered using `std::chrono::steady_clock`. When `onRawDataFrameReceived` fires, it measures the elapsed milliseconds and skips any frame that arrives sooner than `1000 / target_fps_`. The example target is 30 fps:

```cpp
class ThrottledRenderer : public IZoomVideoSDKRawDataPipeDelegate {
    auto last_frame_ = std::chrono::steady_clock::now();
    const int target_fps_ = 30;
    
    void onRawDataFrameReceived(YUVRawDataI420* data) override {
        auto now = std::chrono::steady_clock::now();
        auto elapsed = std::chrono::duration_cast<std::chrono::milliseconds>(now - last_frame_);
        
        // Throttle to target FPS
        if (elapsed.count() < (1000 / target_fps_)) {
            return;  // Skip frame
        }
        
        last_frame_ = now;
        RenderFrame(data);
    }
};
```

Only a frame that is actually rendered updates `last_frame_`.